`result_code` on the Claude Compliance API activity `mcp_server_managed_auth_issuer_registered` (GET `/v1/compliance/activities`) gives a more specific code than `outcome` for how a request ended when an MCP server's authorization server was asked to trust an identity issuer. With outcome "success", the code is "success". With outcome "refused", it is "access_denied" when the authorization server refused the request as not permitted, "issuer_in_use" when it reported that the issuer is already registered, or "authorization_server_rejected" for any other refusal. Values may be added over time.